Before retiring a Claude API key used by an e-commerce product-description generator, a developer checks how much traffic it still carries. Filtering on the key as the caller's identity returns nothing, yet the generator is clearly running.

Two filters in the Usage and Cost Analytics API (beta) accept a key ID, and they ask different things. `api_key_ids[]=apikey_...` matches every request the key authenticated, regardless of who gets the attribution. `actor_ids[]=apikey_...` matches only requests attributed to the key itself. A service account key's requests are attributed to its linked service account, which explains the empty result.

For a Claude Console organization, this Python SDK call measures all traffic through the key:

```python
client = anthropic.Anthropic()

rows = client.beta.organization.analytics.usage.list(
    starting_at="2026-09-01T00:00:00Z",
    ending_at="2026-09-08T00:00:00Z",
    api_key_ids=["apikey_01Rj2N8SVvo6BePZj99NhmiT"],
)
```